`files.delete(uploaded.id)` removes the original file that was uploaded for mounting into a Claude Managed Agents session, where `uploaded` is the result of `client.beta.files.upload({ file })` in the TypeScript SDK. Until that delete call is made, the original stays. The session itself uses a separate, session-scoped copy made at session creation. That copy has a different lifetime: it is garbage-collected along with the session.